Defining an agent's configuration once, reusing it and keeping it versioned is a need that comes up when building on Claude Managed Agents. A team running the same research agent repeatedly would be one example. The Claude API meets the need at these two endpoints:

```
POST /v1/agents
GET  /v1/agents
```

Both belong to the Agents API, which is a beta API.